An expired file in the Claude Files API can't be used in a message: a Claude API message request that references it fails. A file gets its expiry at upload, which in the Claude API Go SDK (1.65.0 or later, no beta header) means setting `ExpiresInSeconds` on `anthropic.FileUploadParams`. The value can't be changed later, so it should cover the whole period in which messages will reference the file. The returned `ExpiresAt` field shows when that period ends.